**Q:** What exactly gets torn down when scripts run out of memory in Claude Managed Agents? I have to write recovery logic for async tools.

**A:** With async tools (beta, header `managed-agents-2026-04-01`), a thread's open scripts share one memory limit. Past it, the server ends one or more scripts, closes their open calls, and the agent gets an error. A script that ends might not be the one that passed the limit.

In a cloud environment the teardown reaches the shell, just as it does when the agent itself ends a script. The server ends the script's running command and the background processes that the command started. The command can't clean up, so your recovery logic should expect leftover locks and partly written files.